`get_doc` and `search_docs` belong to the Claude Platform docs MCP server, which is the recommended way to fetch current documentation from platform.claude.com. If these two tools are available in a session, they are the ones to use. The same server offers two more tools, `get_navigation` and `get_api_endpoint`.